**Editing exercise: repair three prompt fragments for Claude Fable 5.1**

Find the flaw in each fragment before reading the answer.

**Fragment A**, inherited from a prompt for an earlier Claude model:

```text
Never use bullets, headers or bold.
```

*Answer.* The rule targeted earlier models' overuse of bullets and bold. Claude Fable 5.1 already bolds less and turns less often to headers, lists or quotation marks in chat. Delete the line or say when formatting is appropriate: lists on request or when multifaceted content is clearer with them, none when the person explicitly wants minimal formatting, and plain prose for conversational, personal or emotional exchanges.

**Fragment B**, meant to fix dense, ornate replies:

```text
Write better.
```

*Answer.* The fragment names no fault. Define mannered prose, which swaps direct statement for metaphor and flourish, as in "this point earns its keep" for "this point still matters." Explain that it costs the reader effort and imports unintended connotations, and ask for the literal phrase when one exists. "Please remove all mannered prose." tends to work as a short form.

**Fragment C**, from the `<response>` part of Anthropic's quoting sample. That sample is an `<example>` block with `<user>`, `<response>` and `<rationale>` tags that shows Claude Fable 5.1 how to summarize retrieved text without unmarked quotation. The application's tool is called `find_articles`.

```text
[web_search: Harbor Bridge closure Riverton Ledger]
[web_search: Harbor Bridge closure Coast Dispatch]
```

*Answer.* Both lines should carry the application's own tool name, so that the model understands them as templated tool output and not as literal text to produce:

```text
[find_articles: Harbor Bridge closure Riverton Ledger]
[find_articles: Harbor Bridge closure Coast Dispatch]
```